An operations director at a mid-sized drug developer is deciding which teams should hear about a new research add-on for Claude. She does not want to bother departments that would get nothing from it.

The listing for the Arca Life Sciences plugin (Arca FDA, Trials & PubMed in the Claude marketplace) names its intended users directly: life sciences, pharma, biotech, drug development, regulatory affairs, regulatory intelligence, medical affairs, quality assurance and medical research. At her company, that points to the regulatory, medical affairs, quality and research groups. The fit follows from what the plugin does, which is search public regulatory, clinical and scientific records with citations to original sources. It is free and needs no Arca account, but it cannot reach private documents, so it will not search the company's own files.